**Q: I'm new to this. If Claude does the drafting from a Slack thread, what is left for the person to do?**

Hema Thanki's experience on Anthropic's product marketing team gives a concrete answer. While drafting customer collateral with Claude Tag, which brings Claude into Slack threads, she noticed that a truncated thread had skewed Claude's framing, so she pasted in the fuller context. According to Anthropic's August 28, 2026 article, her time went to challenging accuracy, supplying sources, and deciding what information to include, rather than to hours of researching and drafting. Anthropic described these as tasks that required human judgment and said they made the customer asset stronger.